**Counting commits and pull requests made through Claude Code**

An engineering lead who wants to track version control output from Claude Code has two OpenTelemetry counters to query. Git commits made via Claude Code are tallied in `claude_code.commit.count`. Pull requests and merge requests share one tally, and it covers both routes of creation: a shell command or a tool from an MCP (Model Context Protocol) server. That second counter is `claude_code.pull_request.count`.